**An old tutorial told me Claude file uploads require `files-api-2025-04-14`, so my Go client sends it every time. Still necessary? Any downside to keeping it?**

That tutorial dates from the beta. `files-api-2025-04-14` is the old beta header for the Files API, which is now out of beta. Code that sends it can be migrated to `client.Files` with no beta header, as long as the Claude API Go SDK is version 1.65.0 or later.

Keeping the header does change one thing: requests that send it get a file's expiry time back only when an expiry was set. If your code reads `ExpiresAt`, use `client.Files` without the header. There, a file with no expiry has the zero `time.Time` in that field.